A specific regulation, a company policy or a past incident can each explain why a team bans an AI use case outright. Other uses may go ahead once a condition is met, such as a privacy review, an impact assessment, legal sign-off, restriction to a specific vendor, a human in the loop, or disclosure to affected parties. Capturing these reasons and conditions next to an approved, conditional or never rating is what Anthropic's ai-governance-legal plugin does for every use case in its cold-start-interview skill, part of the claude-for-legal repository.